Choosing the grading model for a Claude API eval starts with one exclusion: the exact model being tested should not judge its own outputs. Where a comparison is close, consider going further with a different family of model or a small jury. The reason is that a judge sharing a family with a tested model leans toward responses that look like its own, a bias named self-preference.